An engineer building a Mac tool for remote design reviews notices that her code is sometimes never told when something happens in a meeting. Handlers that she wrote to receive those notifications stay silent, occasionally from the start and occasionally partway through a call.

For apps on the Zoom Meeting SDK for macOS, the troubleshooting guide in the Zoom plugin for Claude files this under delegate callback gaps. It gives two requirements. Delegate and controller registration must happen before a feature is used. Coordinator and service objects must be kept strongly referenced through the session lifecycle.

One requirement concerns order and the other concerns lifetime, so she checks both. She reads her setup code to confirm that registration comes before the first use of each feature. She then finds what holds each coordinator and service object and confirms that the reference is strong and lasts for the whole session.